`deprecations-and-migrations.md` is a reference file in the phone skill of the Zoom plugin, a partner-built Claude plugin in the anthropics/knowledge-work-plugins GitHub repository. Its path is `partner-built/zoom-plugin/skills/phone/references/deprecations-and-migrations.md`, and its title is "Deprecations and Migration Notes (Zoom Phone)". The file gives a deprecation timeline extracted from the docs, a map from old API endpoints to new ones, a map from old webhook event names to new ones, and a compatibility strategy.